The effort level has a second effect when a Claude model runs in an agent loop, where one task takes several API calls. Besides setting how many tokens the model spends on thinking, text and tool calls, a different level usually changes how many calls the loop makes. Judging an effort change from a single call therefore covers only part of its effect on an agent's task.